**Q: My two teammates disagree. One says always pay for Claude Fable 5.1, the other says always use the smallest Claude model. Who's right?**

Neither rule holds up in Anthropic's measurements. On one coding subset that Claude Fable 5.1 and the model one tier below it both largely saturate (both solve most of it), the lower model at its default effort matched Claude Fable 5.1 for a fraction of the cost. At the other end, the smallest model answered knowledge questions at a fraction of that second-tier model's cost per question, but with markedly lower accuracy. The smallest model fits high-volume work with checkable outputs and does not fit long agentic loops. Settle the argument by pricing candidates in cost per completed task on your own traffic.